Updated Consumer Terms can block Claude Code from starting until the signed-in user acts, and the TypeScript Agent SDK (v0.3.334 or later) tells the application which action is needed through the result's `startup_failure_reason` field. When the user has to accept the terms at a claude.ai URL, that URL is in the `errors` array and the value is `consumer_terms_accept_on_web`. When the user has to review them by running `claude` in a terminal, the value is `consumer_terms_review_in_terminal`.